**Decision Guide: Is a Sequential Workflow the Right Fit?**

A sequential workflow moves a task through AI agents along a predetermined path. The questions below follow the advice in Anthropic's "Building Effective AI Agents" guide.

**Can the task be cleanly decomposed into fixed subtasks?** If so, the guide recommends a sequential workflow. Its main goal is to trade latency for higher accuracy, because each AI call becomes an easier, more focused task.

**Does the process match a listed scenario?** The guide names four:
- multi-stage processes with clear linear dependencies and predictable progression
- data transformation pipelines where each stage adds value that the next depends on
- stages that can't be parallelized
- progressive refinement, such as draft-review-polish

One of its examples is generating marketing copy and then translating it into different languages. Another is writing a document outline, validating it against specific criteria and then writing the full document from the approved outline.

**Is the pipeline well understood?** Sequential patterns are advised when the availability and performance characteristics of every agent are known, and when a failure or delay in one agent is tolerable for overall task completion.

**Does any reason to avoid it apply?** The guide advises against sequential workflows when there are only a few stages that a single agent can accomplish effectively, when agents need to collaborate rather than hand off work, or when backtracking or iteration is required.

**Are the tasks independent?** A parallel workflow distributes independent tasks across multiple agents simultaneously, with results merged or processed concurrently. According to the guide, this pattern excels when diverse perspectives or specializations are required, and concurrent processing brings significant speed improvements.